Anthropic's notice about Claude Opus 4.5, issued November 23, 2026, scheduled `claude-opus-4-5-20251101` to retire on January 22, 2027. The date was set for the Claude API, Claude Platform on AWS and Claude Models on Google Cloud (Anthropic managed). It placed no obligation on Amazon Bedrock or Claude Models on Google Cloud (Google managed), which are partner-operated and pick their own dates. Microsoft Foundry had an exception: February 22, 2027 for Azure subscriptions that sent the model requests before January 22, 2027.